**Q: Minimum ext-apps version for file downloads in an MCP App?**

Version 1.1.2. The `app.downloadFile` method, which an MCP App uses to save a file to the user's device from its UI in Claude, requires `@modelcontextprotocol/ext-apps` 1.1.2 or later. If your project depends on an older release of that package, upgrade it before adding an export feature. Having the right version is only one condition, because Claude doesn't offer downloads everywhere your app's UI can appear. After `app.connect()` resolves, read `app.getHostCapabilities()?.downloadFile` and show your export control only when it is set.